Two styles of fake Claude reply coexist in the tests for a birdwatching identification app. Older tests lean on a mocking library, while newer ones plug a small function directly into the HTTP client. The developer asks whether both need the same repair for the `anthropic` Python SDK 1.x.

They need different ones. SDK 1.x runs on `httpx2`, the maintained fork of `httpx`. Tools that patch `httpx`, namely `respx`, `pytest-httpx` and `vcrpy`, silently stop seeing the SDK's requests until `httpx2.alias_httpx()` runs before they or `httpx` are imported. Under pytest that means an early plugin.

Transport-level fakes, where a handler turns each request into a canned response, need only the import swap:

```python
import httpx2

def handler(request: httpx2.Request) -> httpx2.Response: ...

fake = httpx2.Client(transport=httpx2.MockTransport(handler))
```

The `fake` client is an `httpx2` object, so the SDK accepts it as `http_client=`.